Recruiters using a résumé-sorting product notice one worker in a big batch heading the wrong way. They ask for a text box to correct that worker and a button to cancel it alone.

Neither can be built for these workers. The batch is a workflow run from dynamic workflows in Claude Managed Agents (beta, `managed-agents-2026-04-01`), and the server creates session threads for it as the workflow needs them. A thread is a context-isolated event stream with its own conversation history, and a run's threads have the ordinary type `session_thread`.

Observation is fully supported: the client can list, read and stream each one like any child thread. Control is not, since a run's thread accepts no input from the client and can't be interrupted by its ID. What the product can offer is a "stop batch" button that asks the agent to stop the run, which is the way to stop its threads.